**Q: I'm about to let Claude set up my M5Stack board with the cwc-makers plugin. What actually happens, step by step?**

The m5-onboard skill, part of Anthropic's cwc-makers plugin in the claude-plugins-official repository, provisions an M5Stack ESP32 device in six stages:

1. **Detect** (`detect.py`) finds the serial port and confirms the chip.
2. **Identify** (also `detect.py`) suggests a firmware variant.
3. **Fetch firmware** (`fetch_firmware.py`) downloads the UIFlow 2.0 binary.
4. **Flash** (`flash.py`) writes that image to the board.
5. **Install apps** (`install_apps.py`) uploads the MicroPython files.
6. **Smoke test** (`smoke_test.py`) runs an I2C scan, an LCD test pattern, a speaker beep and a button read.

The last two stages are optional. The orchestrator `scripts/onboard.py` drives the sub-scripts in order and handles the handoffs between them.